**I have a working tool-call loop already. Do tools discovered through tool search need their own handling branch?**

They are handled like any normal tool call. Say `get_weather` is marked `defer_loading: true` and a user asks `claude-opus-5-6` about the weather in San Francisco. Claude searches the catalog with the tool search tool, discovers `get_weather`, and calls it. The response from the Claude API then ends with `stop_reason: "tool_use"`. From there, your code runs `get_weather` and sends back a `tool_result`. The server-side part covers the search and the loading of definitions, while executing the discovered tool remains your application's work.